To set up scvi-tools without Conda, a user first runs `python -m venv scvi-env` to make a virtual environment. Activation depends on the operating system: Windows takes `scvi-env\Scripts\activate`, while Linux and Mac take `source scvi-env/bin/activate`. After that, `pip install scvi-tools scanpy` finishes the job. Anthropic's Bio-Research plugin lists this route as "Pip Only" in `environment_setup.md`, the environment reference of its scvi-tools skill.